Field technicians use a tablet app that shows an agent's troubleshooting steps. Whenever the connection drops in a basement and comes back, a few steps are missing from the transcript.

The app reads the Claude Managed Agents server-sent events (SSE) stream, and that stream has no replay. Reopening it does not resend what the session (the agent's run) emitted during the gap. The app has to combine the live stream with the event list, in this order, on every connect or reconnect:

1. Open `GET /v1/sessions/{id}/events/stream`.
2. Fetch `GET /v1/sessions/{id}/events`.
3. Dedupe by event ID, since an event can appear in both.
4. Proceed with normal handling.

The SDK counterparts are `sessions.events.stream()` and `sessions.events.list()`. The first connection follows the same routine as later ones.